**The `events/` endpoint of a Sentry issue**

The `events/` path under a Sentry issue lists the events grouped in that issue, according to the `sentry-api` skill reference in Anthropic's claude-tag-plugins repository:

```
GET /api/0/organizations/{org}/issues/{issue_id}/events/
```

It takes `query` (a filter within the group), `environment`, `statsPeriod`, `cursor` and `per_page`. Setting `full=true` includes stack traces in the list, and `sample=true` returns events in pseudo-random order. Three further paths each return a single event: `events/latest/`, `events/oldest/` and `events/recommended/`.